HTTP status `400` is what a Claude in Microsoft Foundry deployment hosted on Anthropic returns when a request carries the ID of a user profile from your Claude API organization and the link doesn't exist yet. The link in question joins the organization that holds your Foundry resource to the organization that creates your user profiles. Once it exists, the ID, which attributes the request to an end customer, goes in a header:

```
anthropic-user-profile-id: uprof_011CZkZCu8hGbp5mYRQgUmz9
```